# `block_binding` with `"drop_block"` as the fast way out

`block_binding.prefix_mismatch_behavior`, set to `"drop_block"` inside `thinking`, gets a Claude conversation past the 400 error "bound to a different conversation" by dropping invalid thinking. It needs the header `anthropic-beta: thinking-binding-controls-2026-08-01`.

```json
{
  "thinking": {
    "type": "adaptive",
    "block_binding": {
      "prefix_mismatch_behavior": "drop_block"
    }
  }
}
```

Cost can rise, and output quality and latency can be affected. If you removed a secret, personal data or injected text, or your requests turn thinking off, remove the thinking by hand instead.